**Q: Looking through the Draup for Sales tool list, I'm guessing the ones starting with "ecosystem" are about industries instead of single accounts. True?**

True. In the Draup for Sales listing in the Claude marketplace, the industry-level tools are prefixed `ecosystem_`, while account-level tools are prefixed `accounts_`. The industry-level tools include:

- `ecosystem_get_vertical_it_spend`
- `ecosystem_get_vertical_key_priorities`
- `ecosystem_get_vertical_outsourcing_vendors`
- `ecosystem_get_vertical_outsourcing_customers`
- `ecosystem_get_vertical_organization_top_employers`
- `ecosystem_get_vertical_organization_top_startups`
- `ecosystem_get_organization_increasing_workforce`
- `ecosystem_get_organization_decreasing_workforce`

A vertical is an industry segment. Draup's listing describes the plugin's industry views as covering top priorities, IT spend, outsourcing vendors, top employers and fast-growing or shrinking companies in a vertical.